An engineering manager reads everything in Slack, while a colleague in procurement prefers email, and the lawyer sending contract summaries wants to know how long each should be and where it should go. The stakeholder-summary skill in the commercial-legal plugin of Anthropic's claude-for-legal repository leaves the choice of channel to the plugin's configuration file:

```
~/.claude/plugins/config/claude-for-legal/commercial-legal/CLAUDE.md
```

The summary is delivered through whatever channel that file specifies. Length then depends on the channel. If it is Slack, the skill tells Claude to keep the summary under 150 words. If it is email, the skill's standard format is used as-is: a title line with the verdict, a paragraph on what the agreement does, a paragraph on the catch, a checklist and an approval line.